Leaving `ending_at` out of a Claude Enterprise Analytics API cost or usage request makes the range end either now or 31 days after `starting_at`, whichever comes first. With a `starting_at` of 10 days ago, for example, the range runs to the current time and may include a stretch that has not been fully reported. To see where the known-incomplete part begins, read the `data_refreshed_at` timestamp in the response. Figures from before that timestamp are not guaranteed to be complete either.